**Client ID Metadata Documents as an MCP migration target**

Client ID Metadata Documents are what the Model Context Protocol (MCP) specification names as the replacement for a feature that PR #2858 placed in the Deprecated state in revision 2026-07-28. The feature being replaced is Dynamic Client Registration. New implementations SHOULD NOT adopt it, and existing ones SHOULD move to Client ID Metadata Documents before the first revision released on or after 2027-07-28, when it becomes eligible for removal.